New hires at Mei's logistics firm start every Monday, and leavers go every Friday. She builds the onboarding automation and wants it to put people into the right Zoom chat directory group, take them out later, and check who is currently in each group.

Membership of an IM directory group, Zoom's name for such a group, has its own OAuth scopes, separate from the scopes for the group itself. According to the granular scopes reference in the Zoom plugin for Claude, found in Anthropic's knowledge-work-plugins repository, adding members uses `contact_group:write:member`, deleting a member uses `contact_group:delete:member`, and listing members uses `contact_group:read:list_members`. Each is listed with an `:admin` or `:master` suffix, never without one. With the `:admin` forms, Mei's list is:

```
contact_group:write:member:admin
contact_group:delete:member:admin
contact_group:read:list_members:admin
```